Scrolling through a log at the end of an on-call shift, Kwame spots a warning about a safety check and wonders whether Claude did something dangerous. The log comes from a runner in his newsroom's Claude Code self-hosted environment, which runs cloud sessions on the organization's own machines and is in public beta on Team and Enterprise plans.

A `[runner:warn]` line containing `auto mode's server-side safety check` concerns the review request. It means that a model request asked for auto mode's server-side classifier review and either failed or came back without it. Kwame should follow the advice the line prints.

This warning is one to search for, in the log since the runner last started, when a test session leaves no `auto mode server check` line and the test is therefore inconclusive. That test requires Claude Code v2.1.341 or later on the runner and in the session.